**Briefing: /claude-api cost-optimize**

*What it is.* Anthropic added `/claude-api cost-optimize` to the claude-api skill in Claude Code to run a holistic cost audit of application code that uses the Claude API.

*How it finds the spend.* The command begins by working out where tokens go. It uses the organization's usage and cost reports when a Claude Admin API key is available, or the usage object on each API response when the application logs it. Failing both, it reads the request-building code and estimates.

*What it changes.* It then ranks the available savings, starting with prompt caching (reading back an already processed prompt prefix instead of recomputing it), trimming what each request carries (including a prompt-audit for anti-patterns), bounding output, and batching unattended work. When an evaluation is supplied, it also computes cost and performance across effort levels and model choices.

*Reported results.* Anthropic ran it on four public benchmarks with Opus 5.5 as the baseline:

- **LegalBench, ~67% lower cost.** It cached part of the prompt, set low effort and used the lower-cost Batch API. Thinking tokens dropped ~84% and accuracy moved by less than a point.
- **tau2-bench retail, ~73% lower cost.** It found that ~93% of the prompt could be cached, with no change in pass rate.
- **OfficeQA Pro, ~72% lower cost.** It applied the Batch API and trimmed oversized documents to their most relevant sections, with no significant change in score.
- **SWE-bench Verified, ~24% lower cost.** Prompt caching was already in place, so the savings came from setting effort to medium and limiting the agent's output to a few concise sentences.